Per-thread `usage` in Claude Managed Agents (beta) gives each session thread its own `list_cost` (consumption priced at public list rates) and `active_seconds` (active time). SDK spellings differ by language. Java and PHP use `listCost` and `activeSeconds`. C# and Go use `ListCost` and `ActiveSeconds`, and they call the containing object `Usage`. Thread costs don't sum exactly to the session's `list_cost`, which is the authoritative figure.